A refactoring agent that calls Claude Opus 4.8 through the Messages API without naming an effort level runs at `high`, one step below the starting point recommended for coding and agentic work. Claude Opus 4.7 behaves the same way, and its effort guidance carries over to the 4.8 model. Nothing raises the level automatically. The request has to state it, and the stated value then overrides the API default. The fix is to set `output_config.effort` to `xhigh`:

```json
{"output_config": {"effort": "xhigh"}}
```